**An administrator's session gets a coder's permissions**

Olu leads the database team and holds rights to drop schemas and manage roles. He also starts Claude Code sessions to write migrations against a development database. Rosa, who builds the credential broker, must decide what those sessions receive.

The sessions run in a Claude Code self-hosted environment (public beta on Team and Enterprise plans) and present the JWT from `CLAUDE_CODE_SESSION_ACCESS_TOKEN`. When a service exchanges that token for internal credentials, it should limit capabilities to what one coding session should reach. That means read and write access to the resources needed for coding tasks, and not the administrative capabilities the creator holds elsewhere. The reason is that any code Claude runs, and any tool or MCP server the session starts, can read and present the token.

Rosa's broker sees Olu in `act.sub` and issues read and write access to the development database, without his role-management rights.